Mei is a product designer preparing a workshop on autonomous assistants. She needs a concrete list of the abilities that distinguish such an assistant from something that merely understands code.

The Claude Agent SDK README in anthropics/claude-cookbooks gives one when it explains what makes Claude Code special. It says the answer is not just code understanding, and it names five abilities:

- Breaking complex tasks into manageable steps autonomously.
- Using tools effectively and deciding which tools to use and when.
- Maintaining context and memory across long-running tasks.
- Recovering gracefully from errors and adapting the approach when needed.
- Knowing when to ask for clarification versus when to proceed with reasonable assumptions.

Mei can present these as the README's own claims about Claude Code. It offers them in support of its view that Claude Code's breakthrough is Claude's skill at agentic work.